Enterprise policies can disable auto-updates in Claude Desktop for macOS, and doing so is the advised setup for shared machines. With automatic updating switched off, administrators on Team or Enterprise plans manage updates centrally through their MDM (mobile device management) solution, such as Jamf, Kandji or Microsoft Intune. Without that policy, Claude Desktop updates automatically whenever a new version is released.